Anthropic's early access process depends on candid feedback, the company said in its February 9, 2026 article about Claude Opus 4.6. The honest assessments of customers who test a model before launch directly shape the version that Anthropic ultimately ships. Anthropic noted that not all of the feedback on Claude Opus 4.6 was glowing, and said the process works only because teams are as candid about what is not working as they are about what is.